**Claude Tunnels API and the Admin API tunnel endpoints**

The Claude Tunnels API, served at `/v1/tunnels`, supersedes the Admin API endpoints at `/v1/organizations/tunnels`. The superseded Admin API endpoints have not been removed: they remain available during a migration window. The Tunnels API itself is in research preview, requires the header `anthropic-beta: mcp-tunnels-2026-06-22`, and may change without a deprecation period.

```text
Superseded (Admin API):  /v1/organizations/tunnels
Tunnels API:             /v1/tunnels
```